**Briefing: Anthropic's deployment guide for financial services**

*What it is.* The guide is a practical document that Anthropic put together to help leaders at financial firms chart a rollout of Claude. Anthropic introduced it in the article "Deploying Claude across financial services," dated May 5, 2026.

*What it covers.* According to that article, the guide treats each Claude product, the pre-built finance agent reference architectures that Anthropic has shipped, examples from customers, and a three-phase adoption playbook.

*Whose experience it reports.* Four customers supply stories: AIG, Commonwealth Bank of Australia, IG Group, and Moody's.

*How it sequences adoption.* The playbook moves through foundation, then pilot, then scale. For every one of these stages it lists the actions and pro-tips that Anthropic says work there. The article calls it a playbook "firms can run against today."

*How it sorts use cases.* Use cases are organized by sector, in three groupings. Investment banking sits with private equity. Wealth management sits with asset management. Retail banking sits with commercial banking.

*Stated aim.* Anthropic says the guide shares how financial services firms are using Claude "to compress their most time-consuming work," with customer examples and a practical adoption roadmap.